Helena, a platform lead, has found that staff attach whatever add-ons they like to their desktop tools. She wants to decide centrally what Claude Desktop can be connected to, yet she still wants Anthropic to be able to support the deployment when something breaks.

Among the example security profiles for Claude Desktop on third-party (3P), Restricted matches both aims. It is meant for regulated environments that need to control what users can connect Claude Desktop to while keeping Anthropic supportability. The Standard profile lets users extend the app with their own connectors, which Helena wants to limit. The Locked down profile sends Anthropic no telemetry or logs and delivers no updates, which goes further than she wants.

Restricted is a set of configuration keys and not a built-in preset. Helena adapts its keys to her environment and adds the inference-provider keys for her cloud.